Two adjustments happen at two levels of a browser use declaration in the Claude Messages API. Enabling an individual member tool is done one level down, under that member's name in `configs`. Setting a prompt-cache breakpoint is done at the top level of the entry, with `cache_control`. Applied to the member `javascript_exec`, the result is this `tools` entry for the client toolset `browser_toolset_20260801`, which carries no `name`:

```json
{"type": "browser_toolset_20260801", "configs": {"javascript_exec": {"enabled": true}}, "cache_control": {"type": "ephemeral"}}
```